`format` is the name of the prompt in Claude Academy's example of a document-management MCP (Model Context Protocol) server. An MCP prompt is a pre-built set of instructions that the server offers to clients, and this one serves as a command. A user types `/format doc_id`, giving the id of a document, to have that document reformatted into markdown syntax. The command can be applied to any document.